**What Archive Workspace returns on success (Claude API)**

The Archive Workspace endpoint of the Claude API (`POST /v1/organizations/workspaces/{workspace_id}/archive`) responds to a successful call with HTTP 200 and a Workspace object. The object's `type` field reads `"workspace"`. In the endpoint's example response, the `archived_at` field carries a timestamp. These two fields appear as follows, with the other fields omitted:

```json
{
  "archived_at": "2024-11-01T23:59:27.427722Z",
  "type": "workspace"
}
```